Human judgment emerged as the limiting factor once agents were running in every function at one large enterprise. More agents brought no more judgment, and progress came to rest more heavily on a person closing the loop. Issues were being closed roughly 10x faster across every domain, yet the task count continued to climb. The company was Rakuten, as described in Anthropic's July 2026 article "Working at the frontier: How Rakuten builds agents overnight with Claude Fable 5."